# Porting a Claude script from Python to TypeScript

A prototype written with the Anthropic Python SDK moves to the TypeScript SDK almost line for line. Suppose the starting point is this `quickstart.py`, which runs with `python quickstart.py`:

```python
import anthropic

client = anthropic.Anthropic()

message = client.messages.create(
    model="claude-opus-5-6",
    max_tokens=1000,
    messages=[{"role": "user", "content": "Suggest three names for a hiking club."}],
)

for block in message.content:
    if block.type == "text":
        print(block.text)
```

The Python client is built with no arguments. Its reply keeps a list of content blocks in `message.content`, so the script prints only the blocks whose type is `"text"`.

**Prepare the destination.** In a new directory, initialize the package, set its type to `module`, and install the SDK:

```bash
npm init -y
npm pkg set type=module
npm install @anthropic-ai/sdk
```

**Translate the code** into `quickstart.ts`:

```typescript
import Anthropic from "@anthropic-ai/sdk";

const client = new Anthropic();

const message = await client.messages.create({
  model: "claude-opus-5-6",
  max_tokens: 1000,
  messages: [{ role: "user", content: "Suggest three names for a hiking club." }]
});

for (const block of message.content) {
  if (block.type === "text") {
    console.log(block.text);
  }
}
```

**What stayed the same.** The method is `client.messages.create` in both languages. The model ID `claude-opus-5-6`, the parameter names `model`, `max_tokens` and `messages`, and the property `block.text` all carry over unchanged.

**What changed.** The import becomes `import Anthropic from "@anthropic-ai/sdk"`, and the client is created with `new Anthropic()`. Python's keyword arguments turn into a single object, and the call is awaited. The type check is written with `===`.

**Run it** with `npx tsx quickstart.ts`. Neither version has a credential in its code. Both SDKs read `ANTHROPIC_API_KEY` automatically, and when that variable is not set they use the sign-in from `ant auth login`, the login command of the `ant` CLI.